**Q: Hi all, we just finished applying the HIPAA configuration on Claude Enterprise, and my team is eager to try Cowork on their desktops. Is there anything left to do, or should it just work?**

One step remains. With the HIPAA configuration applied (the organization setting that brings local-mode Claude Code and Cowork under your Business Associate Agreement, or BAA), Cowork in Claude Desktop is covered under the BAA, but it stays off until an Owner turns it on in Organization settings > Cowork.

Coverage applies under versions of the BAA accepted after 12/2/25, and it concerns Cowork in Claude Desktop specifically. Cowork in the cloud isn't available while the HIPAA configuration is applied.